**Keeping a managed wrapper alive for native Zoom callbacks**

Turning a native Zoom Video SDK callback into a managed event means native code has to hold the managed wrapper without the garbage collector removing it. The Zoom plugin's WinForms guide does this with one member:

```cpp
gcroot<ZoomSDKManager^> m_managedHandler;  // Prevents GC
```

Here `ZoomSDKManager` is the C++/CLI wrapper, and the technique is called the gcroot pattern. The member lives in a native class derived from `IZoomVideoSDKRawDataPipeDelegate`, named `VideoPreviewHandler`.